Refusal fallback in Resumable Messages lets a different model take over a turn that was refused. Resumable Messages is a beta feature of the Claude API, enabled with the header `resumption-2026-10-08`, and it reports whether a turn can resume in `stop_details.resumption`. At a refusal, that field can have the type `available_on_other_model`, which is distinct from both `available` and `unavailable`. Whenever `stop_reason` is `refusal`, the application must not run the tool calls contained in that response.